**A conversation about a subagent that nobody could see**

Tomás and Wen were debugging a multiagent Claude Managed Agents session, one in which a coordinator agent hands work to subagents on separate threads. Tomás had attached with `ant beta:sessions connect`, a `beta:` command of Anthropic's `ant` CLI.

**Tomás:** The coordinator delegates, and later an answer comes back. What the subagent did in between is missing.

**Wen:** Did you expand the detail? Ctrl+O shows tool inputs and results, token usage and status events. Starting with `-v` or `--verbose` has it open from the beginning.

**Tomás:** It's open. I also paged back with PgUp, which paused the live follow, and pressed End to catch up again.

**Wen:** Then you've hit the limit of the terminal view. It follows the primary thread only. That thread includes the messages between coordinator and subagents, which explains the handoffs you see. The browser viewer follows every thread:

```sh
ant beta:sessions connect sesn_011CZkZAtmR3yMPDzynEDxu7 --web
```

**Tomás:** A tab opened at `127.0.0.1`. What is serving it?

**Wen:** The `ant` process. It hosts the Console's session viewer locally, prints the URL and launches the browser, unless you pass `--no-browser`. The page talks only to that process, and `ant` makes the API calls, so your credentials never leave the CLI. It keeps serving until you press Ctrl+C.

**Tomás:** I'd like it in my other browser. I'll paste the link there.

**Wen:** That link is spent. It works a single time and only within two minutes. Refreshing the tab you already have is fine, but a second place means running the command again.